**Expected `"RateLimitError"` from `.type`, got something else**

*I figured `e.type` on a Claude API exception in Python would hold the class name. My comparison `e.type == "RateLimitError"` never matches. What's in there?*

It holds the API's own name for the error, not the SDK's class name. On an `APIStatusError` (the Python SDK's class for non-2xx HTTP responses) and its subclasses, `.type` returns lowercase strings with underscores, such as `"invalid_request_error"`, `"authentication_error"`, `"rate_limit_error"` and `"overloaded_error"`. These are the same names that appear in the JSON error body:

```json
{
  "type": "error",
  "error": {
    "type": "invalid_request_error",
    "message": "max_tokens: Field required"
  }
}
```

Change your test to `e.type == "rate_limit_error"`, or catch `anthropic.RateLimitError` as a class.